**What comes back from `evaluate_retrieval`, and what happens if my retriever crashes on a few questions? Do those score zero?**

The Python function `evaluate_retrieval` in the Claude Cookbook guide "Retrieval augmented generation" returns seven values: four summary numbers followed by three per-query lists. MRR here is Mean Reciprocal Rank.

```python
return avg_precision, avg_recall, avg_mrr, f1, precisions, recalls, mrrs
```

Failed questions do not score zero. When the retrieval function raises an exception, the error is logged and the loop moves on:

```python
except Exception as e:
    logging.error(f"Error in retrieval function: {e}")
    continue
```

A skipped question adds nothing to `precisions`, `recalls` or `mrrs`, so the averages cover only the questions that succeeded, and those lists can be shorter than your evaluation dataset. Check the log before comparing two runs.